close-month, a skill in Anthropic's small-business plugin that runs the month-end close, takes two arguments. `--month` selects the month in `YYYY-MM` format and defaults to the previous calendar month. `--save-to` accepts `files`, `desktop` or `both`. Its default value is `files`, which means Drive / OneDrive. With neither argument given, the skill closes the previous calendar month and saves to Drive / OneDrive.